A 404 from the Claude Compliance API does not always point to a missing resource. One variant, called Request not authenticated, comes back when the request carries no key at all, or carries a key that is neither a Compliance Access Key (`sk-ant-api01-...`) nor an Admin API key (`sk-ant-admin01-...`). Every endpoint behaves this way except two: organization settings and Security posture. Status 401 covers a different case, a key of one of those two types that does not authenticate.